Microsoft Graph is what the Claude for M365 add-in consults when a user presses Open on a draft that Claude saved in the mailbox and Outlook refuses to open it. The add-in asks Graph whether the draft still exists. If Graph says the draft is gone, both usage events and the metric that counts the press say so. In any other case, that metric, which is sent to Anthropic, says whether Graph confirmed the draft still exists or the add-in couldn't find out, and usage events and traces don't include this label.